Generic advice such as "eat more vegetables" has stopped being useful to a retired teacher who cooks for herself. Her question is about her own plate: given what she really eats, what is missing and what should change?

Alma's listing in the Claude marketplace describes this use. It says that once Alma, an AI nutrition coach, is connected to Claude, users can ask Claude questions about their actual diet, get personalized guidance, and close nutritional gaps faster. The reason, per the listing, is that the connection carries the user's logged meals, nutrient gaps, Alma Score trends and coaching history into the conversation. With Alma connected, the teacher could ask Claude about the meals she has logged and the nutrients she is lacking, instead of about diets in general.